**Instrument Data to Allotrope skill**

Instrument Data to Allotrope is a skill in Anthropic's Bio-Research plugin that converts laboratory instrument output files to Allotrope Simple Model (ASM) format. It accepts PDF, CSV, Excel and TXT files. The skill supports 40+ instrument types, among them cell counters, spectrophotometers, plate readers, qPCR and chromatography systems.